New eval tasks need a baseline row, measured on the system before anything is altered. So when some chains of agents have no covering task, the advice to the person is to add those tasks and run them against the unchanged system ahead of any change, with a token estimate attached. That is the recommendation the post-baseline check-in gives for uncovered chains in Step 1 of anthropics/single-agent-loop-kit, a kit for moving multi-agent systems toward one agent loop.